`POST /v1/vaults/{id}/credentials/{cred_id}/archive` archives one credential inside a Claude Managed Agents vault. The path carries two identifiers: the vault's ID and the credential's ID. The call purges that credential's secret payload. Vaults, which collect the credentials belonging to an end user, are in beta and need the `managed-agents-2026-04-01` beta header.

```
POST /v1/vaults/{id}/credentials/{cred_id}/archive
```